**`sample()` and `grade_response()` in the Claude Cookbook agentic search harness**

`sample()` and `grade_response()` are the two Python calls that the Claude Cookbook agentic search harness makes for every question. `sample()` runs the agent loop on the Messages API, and `grade_response()` has a fixed judge model, `GRADER_MODEL`, score the answer with F1. Each question becomes one row of a pandas DataFrame, from which mean F1 is computed.

```python
rows = []
for q in SAMPLE_QUESTIONS:
    r = sample(q["problem"])
    g = grade_response(client, GRADER_MODEL, q, r["text"])
    rows.append(
        {
            "id": q["example_id"],
            "tool_calls": r["tool_calls"],
            "in_tokens": r["usage"]["input_tokens"],
            "out_tokens": r["usage"]["output_tokens"],
            "f1": g["f1"],
            "answer": g["extracted_answer"][:60],
        }
    )
df = pd.DataFrame(rows)
print(f"\nMean F1: {df['f1'].mean():.2f}")
```